**Saving tokens in a label-printing loop**

A small shipping company has Claude Opus 4.6 operate a desktop program that prints parcel labels all day. To keep spending down, the developer switched off the model's reasoning altogether, assuming that would produce the least output.

Internal benchmarking of computer use points the other way. With the `computer_20251124` tool, which requires a beta header, Claude Sonnet 4.6 and Claude Opus 4.6 use fewer output tokens at `effort` `low` than with thinking disabled entirely. The reason lies in the loop: at `low` these models make fewer mistakes, and fewer mistakes lead to fewer retries.

For a cost-sensitive loop like label printing, `low` is therefore a strong option. The developer should stop disabling thinking and set `effort` to `low`. The finding is stated for these two models with this tool version, where the general suggested default is `medium`.